**How do pods on GKE get Google-signed tokens to call the Claude API? We've done this on Cloud Run, but never on Kubernetes.**

Google Kubernetes Engine (GKE) needs two steps. Turn on GKE Workload Identity for the cluster, then bind the Kubernetes service account to a Google service account through the `iam.gke.io/gcp-service-account` annotation:

```yaml
apiVersion: v1
kind: ServiceAccount
metadata:
  name: inference-worker
  namespace: prod
  annotations:
    iam.gke.io/gcp-service-account: inference-worker@my-project.iam.gserviceaccount.com
```

The annotation's value is the Google service account's email address. Once the binding exists, the GKE metadata server returns a Google-signed identity token. Your workload then uses Anthropic's Workload Identity Federation (WIF) to exchange that token for a short-lived Claude API access token, as your Cloud Run service does.